**Where in my code does the approve/deny decision go for a paused tool call?** My agent uses `BetaManagedAgentsAutoPolicy` (C#, Claude Managed Agents beta).

It goes in the loop that reads the session's streamed events. Under the `auto` permission policy a call can pause for approval, and that loop answers by sending a confirmation event:

```csharp
using Anthropic.Models.Beta.Sessions.Events;

var events = client.Beta.Sessions.Events;
Task Send(BetaManagedAgentsEventParams e) => events.Send(session.ID, new() { Events = [e] });
Task Confirm(string id, bool allowed) =>
    Send(new BetaManagedAgentsUserToolConfirmationEventParams { ToolUseID = id, Result = allowed ? "allow" : "deny" });

using var stream = await events.WithRawResponse.StreamStreaming(session.ID);
```

Open the stream through `WithRawResponse` before sending your message, since a stream delivers only later events. The decision can come from a person or from your own rule. When nobody is watching the run, deny, and never allow every paused call.